Any chatbot is enough for the hands-on practice, even though the examples are shown in Claude.ai. Besides having such an AI chat tool available, learners are advised to be actively teaching or developing curriculum. These are the recommendations for people taking the Claude Academy course "AI Fluency for educators".